**Q: From what moment does the data retention exemption cover our requests through a vendor? The date on Anthropic's approval email?**

Later than that: it applies once the vendor moves your requests. The exemption lets Covered Models, the Claude models that require data retention, run under the vendor's Legacy zero data retention (Legacy ZDR). After Anthropic approves the application you made from the vendor's link, there are no terms for you to accept for it. Tell the vendor that you're approved, then ask when the move is done.

Two limits hold. The vendor must have Legacy ZDR and must have completed its own steps with Anthropic, and the exemption doesn't cover Cyber Verification Program requests.